**Pre-merge checklist: swapping `AnthropicVertex` for `AnthropicGoogleCloud` in Python**

Use this list for a pull request that moves a Python service from Google-operated Vertex AI to Claude Models on Google Cloud (Anthropic managed), whose SDK client is in beta.

**Before any code changes**

- [ ] Data-location needs have been reviewed. The location is always left at `global`, and Vertex AI's regional and multi-region endpoints have no counterpart. If US-only inference is wanted, every request sets `inference_geo: "us"`, which costs the same 1.1x multiplier as on the Claude API.
- [ ] First-time setup is complete: a Marketplace subscription, two enabled services and an Anthropic organization.
- [ ] The calling identity holds `roles/claude.user` on the project.

**In the diff**

- [ ] The client is replaced, with project and workspace ID set:

```python
from anthropic import AnthropicGoogleCloud

client = AnthropicGoogleCloud(project="my-project", workspace_id="wrkspc_...")
```

- [ ] Older model IDs of the form `<model>@<date>` now read `<model>-<date>`.
- [ ] Each environment has Application Default Credentials, from which the client gets its Google access token. Valid origins are an attached service account on Google Cloud, a key file in `GOOGLE_APPLICATION_CREDENTIALS`, Google's Workload Identity Federation, service account impersonation, or `gcloud auth application-default login` for local work.

**Smoke test**

- [ ] On a 403, consider Google first: `claude.googleapis.com` may be disabled on the project, or the caller may hold neither `roles/claude.user` nor `roles/claude.admin`. Organization-level routes accept only the latter.
- [ ] On a 404 `not_found_error` for a model, choose another model, because the organization has no access to the one requested.